Every Monday, Kwame has to tell the head of a travel company whether advertising did better or worse than before. He usually spends the morning copying figures out of several dashboards and adding them up by hand.

With the Adspirer Marketing Analytics plugin in Claude, one command covers that job:

```
/performance-review
```

Adspirer's listing describes the result as a read-only cross-channel scorecard for the user's connected ad platforms. It shows spend, conversions, CPA (cost per acquisition) and ROAS (return on ad spend). It adds a blended total that combines the channels, and it gives the change against the previous period, which is the comparison his manager asks about. The scorecard covers connected platforms, so Kwame first links his accounts with the plugin's `/setup` command.